**Comparing an append-only compaction option with the current scheme**

A team whose Claude agent keeps recent turns after summarizing, or swaps in a background summary, wants a version that edits nothing already sent, so preserved thinking stays valid. First it needs a baseline: run the eval on today's harness with `drop_block` configured in the eval runner only, leaving production code alone. The candidate is then measured the same way against that baseline. Where the beta is in use, that candidate is on-demand compaction, `compact-2026-09-04`.